# How approval history shapes an organization-only app's options

An OAuth app for Sign in with Claude, a Beta Service, can reach the **Active** status without ever being reviewed. This happens when its owner restricts it to members of the Claude Console organization by selecting that organization under **Who can link** on the **Settings** tab and saving. Members can then sign in, and no one else can.

The label therefore has two meanings. After a review, **Active** says that any Claude user can sign in. After an organization limit, it says that members can. The difference shows when the owner wants a wider audience, because the available option depends on whether Anthropic has approved the app.

Consider two apps that are both members-only today.

**App A has been approved by Anthropic.** Under **Who can link**, **Any Claude user** is available. Its condition is that the homepage is on a proven domain, meaning a domain that the organization has shown it controls.

**App B has not been approved.** The available option is **Test users only**. The owner enters members under **Test users** before saving, up to a limit of 10, and then publishes the app. An organization with 40 members can list only 10 of them. This is why opening an organization-only app can stop members from signing in until Anthropic approves it.

App B's review can go either way. With **Active**, any Claude user, member or not, can sign in. With **Not approved**, only the test users can, and the owner contacts Anthropic support to ask for another review.